**I enabled risk detection on self-hosted Claude Managed Agents two minutes ago and all I see is "Check running." Is it stuck? And what should show up when it's done?**

Two minutes is within the normal range. A risk detection check, which reviews the recent sessions of your chosen agents, can take several minutes, and the **Risk detection** page displays **Check running** until the check ends.

Once it finishes, the page has one row for each risk and agent, ordered so that high risk comes first. To dig into a row, select the risk and then a session. If the page displays an error instead of results, consult the risk detection troubleshooting guidance.